**How was the claude-quickstarts pull request review crew benchmarked? Who decided whether a fix counted?**

The authors of the pull request review crew, a group of Claude agents in the anthropics/claude-quickstarts repository, tested it on 98 fresh pull requests from public Python projects. Of those, 58 contained known bugs, 73 in total.

Two different judges were used. For the known bugs, each project's own later tests decided whether the bug was fixed. For the other real bugs, the ones that weren't on the authors' list, Claude models did the grading. The figures the authors report are means over runs, and the project's `GUIDE.md` has the full table and the measurement method.